**I saw someone mention SEP-1699 in an MCP thread. What is it about, and who wrote it?**

SEP-1699 is a Model Context Protocol (MCP) proposal titled "Support SSE polling via server-side disconnect". Jonathan Hefner is the author, the creation date is 2025-10-22, and its type is Standards Track.

The proposal concerns MCP's Streamable HTTP transport, where a server can answer over a stream of server-sent events (SSE). It proposes changes to that transport to mitigate two kinds of issues: long-running connections and resumability. The central idea, reflected in the title, is that the server may drop the connection itself and the client reconnects later. The proposal has Final status and records the design as accepted, so check the current MCP specification for present-day requirements.